An old link to docs.claude.com still leads to Claude's developer documentation, because that site redirects to its successor. The move dates from November 19, 2025, when Anthropic brought the documentation and the Claude Console together so that developers would have one unified experience. The destination of the redirect is platform.claude.com/docs.